**What happens after the first click**

The technical director of a small theatre is adding a tool that drafts program notes. The Marketplace subscription is done and both services are enabled. He is looking at a button on the Claude page in the Google Cloud console and wants to know what it sets in motion.

For Claude Models on Google Cloud (Anthropic managed), clicking **Activate** starts the Anthropic setup flow. The flow asks for a contact email address and sends a setup link to it, so he needs an inbox that he can open.

The address has a lasting role too. Anthropic uses it for setup and service notices. For an organization that enables HIPAA readiness, Anthropic also records the address with the acceptance of the Business Associate Agreement (BAA).